Chen is designing an assistant for a support team. When a new ticket email shows up, should the assistant interrupt the current conversation, start fresh work, or wait its turn? He searched the protocol for a rule and found none. The MCP Events extension (SEP-3415, created 2026-10-05) deliberately leaves this open.

Whichever delivery mode carries an event (poll, push or webhook), the client SDK surfaces it to the agent runtime. What follows depends on the agent framework. The runtime might inject the event into the conversation context, trigger a new agent turn, or queue the event for processing. The extension does not prescribe any of these and treats the choice as an application-level concern. Chen can therefore pick the behavior that suits his team, such as queuing routine emails for later processing, and implement it in his own application.